**Q: I've built agent systems before, and the plumbing always eats the schedule. I assume the ARIA team at the Built with Opus 4.7 hackathon spent most of their week writing their own sandbox and session handling?**

No, they didn't build that layer. ARIA (Adaptive Runtime Intelligence), the factory-maintenance project by Idriss Benguezzou and Adam Hnaien, ran on Claude Managed Agents. According to Hnaien, "Without Claude Managed Agents, we'd have spent the week building infrastructure that Anthropic already hosts: a sandboxed Python environment, secure execution, session persistence, MCP dispatching." He said that the team instead spent the hackathon week "building the product around that infrastructure." ARIA went on to win the hackathon's Best Use of Claude Managed Agents prize.